**Q: For a budget spreadsheet, can I plug in one fixed discount for Claude prompt caching? Our support bot carries the product manual in its `system` prompt.**

A single figure won't be accurate, for two reasons. The price of a cache read on the Claude API differs by model, so look up the rate for each model you run. The saving also doesn't apply to every call: the first request pays full cost, and subsequent requests pay a much lower price for the cached portion only.

A manual repeated in `system` is a good fit for caching. In the Python SDK:

```python
response = client.messages.create(
    model="claude-opus-5-6",
    max_tokens=16000,
    cache_control={"type": "ephemeral"},
    system=product_manual_text,
    messages=[{"role": "user", "content": "How do I reset the device?"}]
)
```

Give the first request and the later cached requests separate rows in your spreadsheet.